`EnvironmentWorker(...).handle_item()` is the required entrypoint for a per-session container on a Claude Managed Agents self-hosted environment whenever that session attaches memory stores. The Python method, spelled `handleItem()` in TypeScript and `HandleItem()` in Go, services a single work item that the orchestrator has already claimed, and it mounts the stores. A session with no stores may start with `ant beta:worker run` instead. That command is ruled out for sessions with stores because the `ant` CLI worker doesn't mount them.